Wisedocs built a document quality check agent on Claude Managed Agents. The agent uses outcomes, the feature in which a separate grader evaluates output against written criteria, to grade each review against Wisedocs' internal guidelines. Anthropic's May 19, 2026 announcement reported that reviews ran 50% faster while staying aligned with the Wisedocs team's standards.